**Q: If I uninstall the Claude Science desktop app, I lose my projects, but I can always download it again later, right?**

Both halves are the other way around. Uninstalling the Claude Science desktop app removes only the application and keeps your data folder (`~/.claude-science`, or `%USERPROFILE%\.claude-science` on Windows). Projects, artifacts, and conversation history remain on the computer until you delete that folder. The exception is `claude-science uninstall --purge` on Windows, which can delete them too.

Getting the app back is what you can't do. It has closed, Claude Science is now in Claude, and the app is no longer offered for download, including to install it again after an uninstall.